The rating box is a required element on page 1 of the equity research report built by the initiating-coverage skill in Anthropic's anthropics/financial-services repository. It contains six items: the rating, the current price, the target price, the 52-week range, the market cap and the enterprise value. The rating takes one of five values, which are BUY, OUTPERFORM, HOLD, UNDERPERFORM and SELL.